**I got the warning `profile_exclusion_unverifiable` from srt on Windows. What couldn't it verify, and will my session still run?**

The session starts either way. `getWindowsProfileReadWarnings()` in Anthropic Sandbox Runtime (srt, Windows alpha) returns that warning for `unverifiable` items: exclusions in the profile read grant whose deny cannot be written and which could not be examined, so nobody established whether the sandbox account is kept out. Each item's `cause` says why: you may not read the access list, the sandbox account is not known, the path is not on a local drive, or the look failed. `callerReads` says whether you can read the content. If you can read it without seeing its access list, srt treats it as readable to sandboxed commands and reports it with the `unprotected` ones.